**I assume Anthropic's engineers had to hand-tune their new test impact analysis service after launch. Is that right?**

Mostly not. Tuning was needed, but Claude did it largely autonomously, Sachin Malhotra wrote in his September 14, 2026 article about the service, which chooses which tests run on each pull request. The adjustments covered two things: the size of the journal and the number of workers. In the redesigned architecture, stateless listener workers process CI results and append them to that journal, which lives in an in-memory data store. Malhotra reported at the time of writing that the service had remained stable since the tuning.